Did the server block or pause one of your agent's tool calls? In Claude Managed Agents (beta), the answer is recorded on the tool-use events of all three kinds: `agent.tool_use`, `agent.mcp_tool_use`, and `agent.custom_tool_use`. When the session is a multiagent one, also go through every thread's events. The field to read is `evaluated_permission`; Go and C# code refers to it as `EvaluatedPermission`, while PHP and Java code uses `evaluatedPermission`.